Priya is learning to build agents and wants to see what a finished business report from one looks like before she runs anything herself. The anthropics/claude-cookbooks repository on GitHub has an example at `claude_agent_sdk/chief_of_staff_agent/output_reports/hiring_decision.md`. It is a sample output report from the chief of staff agent example built with the Claude Agent SDK. The report is written for TechStart Inc, a made-up company, so every figure in it is sample data. Titled "Budget Impact Analysis: Hiring 3 Senior Engineers" and dated December 4, 2024, it works through costs, burn rate and runway, compares alternative options, assesses risks and ends with a final recommendation. To read it locally, Priya can clone the repository:

```
git clone https://github.com/anthropics/claude-cookbooks.git
cd claude-cookbooks/claude_agent_sdk
```

The file is then under `chief_of_staff_agent/output_reports/`.